Adding a seat shows up in the following month's Claude API credit, because Claude Team plans count seats as of the start of each billing month, beginning with the very first credit. Take a team whose two Premium seats and three Standard seats yield $260 USD monthly. After it buys a third Premium seat, worth $100 USD, the credit for the next month is $360 USD.